**Q: Using `ant beta:worker poll --on-work ./spawn.sh`. Where does my script get the session secret, and how does the container receive it?**

Read it from standard input. For Claude Managed Agents (beta) self-hosted sandboxes, the `ant` CLI poller sends the claimed work item to your script as JSON on stdin, and the credential Anthropic issued for the session is in the `secret` field. Give it to the worker by setting `ANTHROPIC_WORK_SECRET` in the sandbox's environment. This version needs `jq` on the poller host:

```bash
#!/bin/bash
ANTHROPIC_WORK_SECRET="$(jq -r '.secret // empty')"
export ANTHROPIC_WORK_SECRET
exec docker run --rm \
  -e ANTHROPIC_SESSION_ID -e ANTHROPIC_WORK_ID \
  -e ANTHROPIC_ENVIRONMENT_ID -e ANTHROPIC_BASE_URL \
  -e ANTHROPIC_WORK_SECRET \
  your-image
```

The worker inside the container then authenticates with that value.